Someone in the United States who needs a primary care doctor or a specialist, and who wants to compare candidates by specialty, by the medical need involved, by where they practice, or by which insurance plan applies, can do that search from Claude. The plugin built for this job is Vital Care Finder, which appears in the Claude marketplace under the address claude.com/marketplace/plugins/vital-care-finder and covers US doctors.